**Configuration review: proposed domain entries for a Claude Tag bundle**

An admin drafted five domain entries for a bundle used by engineering Slack channels that run in an Anthropic-hosted environment. A domain entry lets Claude's sandbox reach a hostname and attaches no credential.

**Entry 1: `*.example.com`, meant to reach `example.com` and its subdomains.** The wildcard sits in the leftmost label, where the **Domain** field accepts it, and it matches subdomains at any depth. It does not match `example.com` itself, so add a second entry for the bare hostname.

**Entry 2: an MCP server that needs no key, with defaults unchanged.** This will fail. Under **Advanced**, an entry starts as **Read-only**, which permits `GET`, `HEAD` and `OPTIONS`, while traffic to an MCP server includes `POST` requests. Select **All methods** or **Custom**. If only part of the host is needed, add a regular expression such as `^/api/` under **Path patterns (optional)**. This server also listens on a port other than `443`, so **Ports** must list that port.

**Entry 3: a common package registry.** It is probably unnecessary. The channel's environment, the compute configuration its sessions run in, has a network access setting that starts at **Limited access**. In an Anthropic-hosted environment, that default usually makes common package registries reachable already.

**Entry 4: a vendor API that requires a key.** Remove it and create a connector, which supplies Claude with a credential. Domain entries are for hosts called without a key, such as a public API.

**Entry 5: a host already covered by a federated connection.** Remove it as well, since the entry can cause Claude's requests to go out with no token.